**One of our workers got a `401` in the middle of a session right after we cleaned up old environment keys. What happened, and how should we have done it? We self-host Claude Managed Agents.**

That matches a worker still using a revoked key. Such a worker gets a `401` error and gives up the session it was serving. Revoke a key only once no worker uses it, meaning that every process that polls has the new key in `ANTHROPIC_ENVIRONMENT_KEY` and has been restarted.

Find the old key's ID with `cma-server-admin list-keys`, using the same `-base-url`, `-env` and `-key-file` flags, and pass it as `-key-id`:

```bash
echo "$ANTHROPIC_API_KEY" | ./cma-server-admin revoke-key \
  -base-url http://127.0.0.1:8400 -env env_01595EKxaaTTGwwY3kyXdtbs \
  -key-id etok_01AbCdEfGhIjKlMnOpQrStUv -key-file -
```

`ANTHROPIC_API_KEY` holds the server API key, and this local address requires the port-forward.